Imani is a blind backend engineer who edits long prompts entirely by keyboard. When she wiped out a word or a whole line with a shortcut, she needed to hear exactly which text had disappeared.

Claude Code 2.1.218 added that feedback. In `--ax-screen-reader` mode, Claude Code gives screen-reader announcements of the deleted text for word and line deletions. Five shortcuts are covered: `Option+Delete`, `Ctrl+W`, `Cmd+Backspace`, `Ctrl+U` and `Ctrl+K`.

The announcements belong to that mode, so Imani runs Claude Code with the flag:

```bash
claude --ax-screen-reader
```

After that, pressing `Ctrl+W` or `Ctrl+U` while editing a prompt leads to an announcement of what was removed, and she can decide whether to type it again.